`permissions.allow`, `permissions.deny`, and `permissions.ask` in a computer's Claude Code managed settings apply together with the Enterprise Admin Console's settings while a developer is signed in. The same goes for `deniedModels`, `deniedMcpServers`, `disabledMcpjsonServers`, `sandbox.network.deniedDomains`, `sandbox.filesystem.denyRead`, `sandbox.filesystem.denyWrite`, blocked marketplaces, and Auto mode's deny rules. One version exception exists: before Claude Code 2.1.337, the computer's `permissions.allow` stops applying at sign-in.